**Q: So my agent exists, my environment exists, and now I'm staring at an empty `sessions->create()` in PHP. What goes between the parentheses for a basic Claude Managed Agents run?**

A basic start uses four named arguments. `agent:` identifies the agent you already created, `environmentID:` takes `$environment->id`, `asyncTools:` is set to `['type' => 'enabled']`, and `title:` is a text label for the session.

```php
$session = $client->beta->sessions->create(
    agent: ['type' => 'agent', 'id' => $agent->id, 'version' => $agent->version],
    environmentID: $environment->id,
    asyncTools: ['type' => 'enabled'],
    title: 'First run',
);
echo "Session ID: {$session->id}\n";
```

Mind the capital `ID` in `environmentID`. The call returns a session object, and `$session->id` is the value you pass to later calls such as `$client->beta->sessions->events->send()`.